**Q: Event name for an admin accepting someone's request to join our Claude org?**

That is `org_join_request_approved`. The Claude Compliance API returns it from the activity feed (`GET /v1/compliance/activities`) when an admin approved a request to join an organization. It has an `actor` field, plus the optional `id`, `created_at`, `organization_id` and `organization_uuid`.

```
GET /v1/compliance/activities?activity_types[]=org_join_request_approved
```

Similar names cover different events. `org_join_request_created` records a user's request to join, `org_join_request_dismissed` records an admin dismissing a request, and `org_join_request_instant_approved` records a request that was instantly approved. `org_join_proposal_decided` concerns a whole organization that was proposed to join a parent organization.